**Redeeming early in Claude is allowed but permanent**

No limit has to be reached before a Claude user redeems an offer that restores usage. A person with plenty of usage left may still apply it. The action is irreversible, though, so there is no way to take it back once it's done. Both rules, the freedom of timing and the lack of an undo, apply to the limit reset that eligible Claude plans occasionally receive.